The roi-attribution skill belongs to Common Room's partner-built plugin in Anthropic's knowledge-work-plugins repository on GitHub. It ties sales rep activity in Common Room to Salesforce outcomes such as opportunities, pipeline and closed-won deals. Its final stage, Step 6, is titled "Save the result as a segment" and instructs Claude to offer to store the attribution result as a Common Room segment. The offer has a condition attached: Claude makes it when the attribution produced a list of accounts worth acting on.